**Decision Guide: How Far to Rely on `diligence-grid` Output**

The `diligence-grid` template in anthropics/claude-for-legal is a Claude Managed Agent that reviews documents in a virtual data room. Each steering event selects either watch mode or grid mode. Its README gives warnings that settle the following situations.

**If the watch report tags an upload "low priority":** keep it in line for review. Watch mode looks for uploads since a cutoff, sorts them by the deploying team's diligence request-list categories, and flags the high-priority ones (Material Contracts, Litigation, IP). It classifies from metadata and previews, not full documents. A low-priority upload can be the side letter that changes the deal, so the report works as a queue and not as a filter.

**If the schema calls a contract immaterial:** do not take that label as a legal conclusion. The materiality filter and the column classifications apply heuristics, not legal judgment, and in the README's words, "A contract the schema calls immaterial may be the one that kills the deal."

**If a grid cell is marked `answered`:** verify it anyway. The cell is wrong if the extractor worker misread the clause. Read the document, check the verbatim quote in the cell, and then mark the `Verified` column.

**If you are estimating review hours:** count broadly. Reviewer time scales with `unclear` + `needs_review` + `answered` cells, not only with the flagged ones.

**If someone wants to use the grid as deal work product:** involve a lawyer first. Every cell is a lead that needs verification. Until a lawyer has read the underlying documents, the grid is not a representation, a disclosure schedule or a diligence memo, and the lawyer decides what goes into any of the three.